**A minute of failures that clears without intervention**

An identity provider publishes a new key at noon and signs tokens with it at once. For as long as 1 minute, exchanging those tokens through Claude Platform's Workload Identity Federation can produce signature errors, which stop once Anthropic has the new key. This pattern occurs with issuers registered in `explicit_url` or `discovery` mode. The cause is Anthropic's JWKS cache, its stored copy of the issuer's public keys, which has to refresh first.